**My office bought Excel 2019 outright years ago, no subscription. I also have Excel on my Android phone. Will the Claude add-in work on either?**

Neither one is supported. The Claude for Excel add-in does not run on Excel 2016 or Excel 2019 under a perpetual or volume license, and it does not run on Excel on Android. The versions that do work are Excel on the web, Excel on Windows with a Microsoft 365 subscription (build 16.0.13127.20296 or later), and Excel on Mac version 16.46 or later (build 21011600 or later), which also needs macOS 13.3 or later. You also need a Pro, Max, Team or Enterprise plan for Claude.